Before an app can post `user.message` events to the hosted shopping agent from Anthropic's commerce-agents repository and read the events that stream back, it must tie an agent, an environment and a vault together. The vault stores the MCP server's credential, and URL is the key by which Managed Agents pairs that entry with the server in the manifest. The three ids go into the request that creates the session:

```bash
H=(-H "content-type: application/json" -H "x-api-key: $ANTHROPIC_API_KEY"
   -H "anthropic-version: 2023-06-01" -H "anthropic-beta: managed-agents-2026-04-01")
curl -sS https://api.anthropic.com/v1/sessions "${H[@]}" -d '{"agent": "<AGENT_ID>",
  "environment_id": "<ENVIRONMENT_ID>", "vault_ids": ["<VAULT_ID>"]}'
```